Keeping teacher notes off student handouts is handled through where content is registered. In a social studies lesson, the explanation of why each source was picked is one sentence, and it must never show on the student page. The source-pairing rationale, the Background-Knowledge Builder and the "Why chosen / Where to find it" notes appear in the `lesson_plan` document alone. Anthropic's `k12-lesson-plan-creation` skill achieves this with teacher-only keys in `lesson.json`, such as `shared.source_a_rationale` for a "Why this source" line.